"Which team is `chan_` and which is `claude_proj_`?" asks the operations lead at a podcast network, looking at a Slack digest of Claude spend. The digest reads the Usage and Cost Analytics API grouped by project, a beta feature for Claude Enterprise organizations with access to project tags. Those reports identify claude.ai projects only by ID.

Names come from the Claude Enterprise Analytics API, and the Analytics API key that fetched the report works there too. The prefix of each ID picks the endpoint:

| Prefix | Endpoint to call |
| --- | --- |
| `claude_proj_` | Get Chat Project Usage |
| `chan_` | Get Project Usage |

The `chan_` prefix belongs to the new projects experience. A digest that contains both kinds of ID needs both calls. It should also cope with gaps, since either endpoint can leave a project unnamed.